`ZoomVideoSDKVideoCanvas` is the class through which the Zoom plugin's Raw Recording guide accesses raw video on iOS. The app assigns a delegate to the canvas, and the delegate implements `onRawDataFrameReceived(_ pixelBuffer: CVPixelBuffer)`:

```swift
let canvas = ZoomVideoSDKVideoCanvas()
canvas.delegate = self

func onRawDataFrameReceived(_ pixelBuffer: CVPixelBuffer) {
    // Process video frame
    // Note: Performance-intensive on mobile
}
```

The guide says raw data access on iOS is more limited than on desktop. It warns of higher battery consumption and a possible impact on app performance, and it does not recommend the approach for long recordings.